Fallback credit suits three situations on the Claude Messages API. The first is an application with its own code for retrying after a refusal. The second is a workload that caches long conversations or long system prompts. The third is a wish to have the second model pick up a partly written answer rather than begin again. The feature is in beta (`fallback-credit-2026-07-01`) and works through a token that the refusal returns and the retry sends to another Claude model.